**Must I execute the whole eval before the loop even begins? Yesterday's output is sitting right there.**

Yesterday's output can do the job. Before hill-climbing a Claude-powered app (changing it and rerunning a fixed eval, round after round), the `/claude-api hillclimb` flow calls for one trial run. Its purpose is to confirm that the eval works and to show the shape of its output. A recent results file is an accepted substitute when one is handy. Whichever you use, check that every case carries the full transcript, `model`, `usage` and the grade dict, because an aggregate score alone is not enough. The eval audit of cases, runner and grader still follows.